# Troubleshooting: a Claude Code mod's guard didn't act on a command

These entries apply to a JavaScript hook on `tool.call`, the Claude Code event that fires just before a tool runs, when the hook is meant to refuse or hold shell commands.

**The command ran, and the hook has a bug or is slow.** Claude Code skips a hook that throws or times out, and the command then continues as it would with no mod installed. The fix is a `.catch` handler, chained onto the registration that `on` returns, which refuses the command. Don't confuse it with a `catch` block inside the hook; the two are separate.

**A command held for the user's decision ran anyway.** Look at what the hook was awaiting. Time inside `$.ui.ask`, the method that puts a question to the user, is exempt from the hook's time limit. Time spent on a promise you created yourself is counted, and once the limit passes the hook is skipped and the held command goes ahead. Move the wait into `$.ui.ask`, and add the `.catch` handler for the timeout case.

**`git push -f` went through with no question.** Check the pattern. This one, used for a confirmation hook on the Bash and Monitor tools, doesn't cover that spelling:

```javascript
const RISKY = /\brm\s+-rf?\b|\bgit\s+reset\s+--hard\b|\bgit\s+push\b.*--force/
```

It recognizes `rm -r`, `rm -rf`, `git reset --hard`, and `git push` with `--force`, and it misses other spellings.

**The call was blocked, but the hook never ran.** A hook in managed settings may have stopped it first. Managed hooks run ahead of every mod's `tool.call` hook, and when one blocks a call, no mod's `tool.call` hook runs for that call.